**What values can `type` have after I remove someone from a workspace?**

I'm typing the responses in our Claude API client and would like to know whether `type` needs an enum with several cases for this call.

**Answer:** One literal is enough. In the response of the Claude API's beta Delete Workspace Member endpoint, `type` names the deleted object type, and for Workspace Members it is always `"workspace_member_deleted"`. That string is also the field's default.

So after a successful `DELETE /v1/organizations/workspaces/{workspace_id}/members/{user_id}`, you can model `type` as the constant `"workspace_member_deleted"`. The parts of the success object that vary between calls are its other two fields, the strings `user_id` and `workspace_id`.